Players of a trivia app tap "Explain this answer" and then see nothing until Claude has written the whole explanation. The Java backend calls `client.messages().create(params)`, which hands back one finished `Message`, so there is nothing to display in the meantime.

The Anthropic Java SDK offers streaming methods for this case. A streaming method returns the response as a series of chunks, and the code can handle each chunk the moment it arrives, without waiting for the complete reply. For the Messages API, the method is `createStreaming`:

```java
MessageCreateParams params = MessageCreateParams.builder()
    .maxTokens(1024L)
    .addUserMessage("Explain why Canberra is the capital of Australia.")
    .model(Model.CLAUDE_OPUS_5_6)
    .build();

try (StreamResponse<RawMessageStreamEvent> streamResponse = client.messages().createStreaming(params)) {
    streamResponse.stream().forEach(chunk -> System.out.println(chunk));
}
```

The trivia backend replaces the print call with code that forwards each piece to the player's screen. A synchronous client returns `StreamResponse`, as shown, while an asynchronous client returns `AsyncStreamResponse`.